**Q: Claude Fable 5.1 to Claude Fable 5.2: what can actually break?**

Four changes can break Messages API code:

1. A failed prefix check, which catches edits to `system`, `tools`, or earlier messages when thinking blocks are sent back, returns a 400 error on Claude Fable 5.2.
2. Claude Fable 5.1 can't read thinking blocks that Claude Fable 5.2 produced.
3. The earlier computer use tool, `computer_20251124`, returns a 400 error on every platform except Amazon Bedrock.
4. With the advisor tool (beta), a Claude Fable 5.2 executor, meaning the model that consults the advisor, accepts only Claude Fable 5.2 or Claude Mythos 5.2 as its advisor.

The second change produces no error: the API drops the unreadable blocks and the request succeeds without that reasoning.